**What goes into and comes out of a forked skill in Claude Code**

A skill marked `context: fork` runs in its own subagent. Its behavior is easiest to predict by tracing its inputs, its result and its side effects.

On the input side, the agent type provides the system prompt and the `SKILL.md` content serves as the task. CLAUDE.md loads according to that agent's startup context, which is where agent types differ. Explore and Plan, both built in, begin with neither CLAUDE.md nor git status so that their context stays small. A skill with `agent: Explore` therefore sees none of your CLAUDE.md files, and anything the task requires belongs in `SKILL.md`.

The reverse arrangement assigns these roles differently. A subagent defined with a `skills` field takes its system prompt from its own markdown body and its task from Claude's delegation message. It additionally loads the preloaded skills and, following its startup context, CLAUDE.md.

The result's destination matters in dynamic workflows. When an agent in a workflow invokes a forked skill, the agent waits and receives the output, even if the frontmatter omits `background: false`. Versions before v2.1.295 behaved otherwise: the agent didn't wait for a skill running in the background, and the result went to the main conversation rather than to the agent.

File edits are the side effect to plan for. A forked skill running in the background writes outside the session's checkpoints. Afterward, `/rewind` brings back only files that Claude had edited earlier in the conversation. Changes the skill made to any other file persist, and git is the way to undo them.